A new admissions supervisor at an expo has inherited someone else's setup on the ADITUS Evo platform. She wants to look before changing anything: how items are grouped, and which items and time windows belong to each entry category.

The ADITUS Evo MCP connector, which can be added to Claude from the Claude marketplace and links AI assistants with the platform, lists read tools whose names begin with `get_`. Among them are:

```
get_article_groups
get_article_groups_by_id
get_article_groups_by_id_article_layout
get_access_classifications_by_id_article_assignments
get_access_classifications_by_id_timeslots
```

Three of these concern article groups: the groups in general, one group by ID, and a group's article layout. The other two start from an access classification's ID and cover its article assignments and its timeslots. For the supervisor, the article-group tools address the grouping question, and the access-classification tools address the entry categories.